**Which AWS account and principals does the EFS setup let into our bucket? I'm reviewing the trust side.**

The IAM roles created by the Enterprise Frontier Safeguards (EFS) Terraform file for Amazon S3 trust callers in Anthropic's AWS account, `804820989669`. That account exists only in the standard AWS regions, which is why the file doesn't work in GovCloud (US), China or another separate part of AWS.

Two of the roles show how callers are narrowed by name. The transcripts role is called by Anthropic roles matching `anthropic-storage-broker-*`, and the review role by those matching `anthropic-review-broker-*`:

```
arn:aws:iam::804820989669:role/anthropic-storage-broker-*
arn:aws:iam::804820989669:role/anthropic-review-broker-*
```